Fix Test is a specialized skill in the Vanta plugin for Claude, the plugin that connects Claude to Vanta's security and compliance platform. It writes targeted infrastructure-as-code (IaC) remediation against the user's local code. Fix Test also opens a pull request for the change, and it does so when the user is ready.